**Which types do I import to annotate a Python middleware for the Anthropic client? I want to print the method, URL and status code.**

Import `Anthropic`, `APIRequest`, `APIResponse` and `CallNext` from `anthropic`. The request object exposes `method` and `url`, and the response exposes `status_code`:

```python
from typing import Any

from anthropic import Anthropic, APIRequest, APIResponse, CallNext


def logging_middleware(request: APIRequest, call_next: CallNext) -> APIResponse[Any]:
    print(f"-> {request.method} {request.url}")
    response = call_next(request)
    print(f"<- {response.status_code}")
    return response


client = Anthropic(middleware=[logging_middleware])
```

`call_next(request)` forwards the request to the next handler, and the function returns the response. The `middleware` list registers it on the client. Expect one pair of lines per attempt, since automatic retries pass through middleware again. This version is for the synchronous client; `AsyncAnthropic` accepts only async middleware.